**Comprehension via Read-Aloud (Lesson Type B) in `k12-lesson-plan-creation`**

Comprehension via Read-Aloud is the K–2 lesson type that the Claude for Teachers skill `k12-lesson-plan-creation` uses for RL/RI (Reading Literature / Informational) standards. Its typical arc has six parts:

1. Phonics Warm-Up (5 minutes)
2. Read-Aloud, with planned stops for oral text-dependent questions
3. Text-Dependent Discussion: oral think-pair-share progressing from general understanding to key details, vocabulary and simple inference, with every student responding
4. Vocabulary (2 Tier 2 words)
5. Shared Writing
6. Exit Ticket (one oral or simple written comprehension question)